**Is `display_name` what identifies a vault credential?**

*New to Claude Managed Agents. I'm adding a Notion MCP token and a plain API key for a CLI to the same vault. What is each one looked up by?*

The key isn't `display_name`. It depends on the category of credential you add with `client.beta.vaults.credentials.create(...)`.

MCP credentials (`mcp_oauth` or `static_bearer`) are keyed by the MCP server URL, given as `mcp_server_url`, for example `https://mcp.notion.com/mcp`. The token is injected when the agent connects to a server at that URL, and if nothing matches, the connection is attempted unauthenticated.

Environment-variable credentials (`environment_variable`) are keyed by `secret_name`, the name of the variable, such as `NOTION_API_KEY`. Your MCP token therefore needs the right server URL, while your CLI key needs the variable name that the CLI reads.